**Requests covered by SDK auto-resume**

With an auto-resume helper on the client, the Anthropic SDK acts on requests made through `client.beta.messages`. The equivalent is `client.Beta.Messages` in C# and Go, `client.beta().messages()` in Java and Rust, and `$client->beta->messages` in PHP. For those requests the SDK enables Resumable Messages (beta), sends the beta header, and merges the output of all the turn's requests into one response. The stream doesn't repeat output from before a pause. Each underlying request is billed by the Claude API.